**Q: Opted in to letting my chats improve Claude. Changed my mind. Am I stuck?**

You aren't stuck. Users of Claude Free, Pro and Max keep full control over their privacy and model improvement settings and can adjust them at any time. The controls are at https://claude.ai/settings/data-privacy-controls. Model Improvement is the setting that lets Anthropic use your chats or coding sessions, including Claude Code sessions on those accounts, to help improve Claude. Step-by-step instructions are in Anthropic's article "How do I change my model improvement privacy settings?" on privacy.claude.com. Keep in mind that conversations flagged by safety classifiers may still be used for trust and safety models, harmful content detection, policy enforcement, or safety research.